**Hypothetical postmortem: a signature failure mistaken for an overdue upgrade**

*Background.* A team runs `axt-verify`, Anthropic's verifier for the beta Access Transparency transparency log on Claude Platform. Each release has one or more log signing keys built in, taken from Anthropic's published key fingerprints, and never asks the API which key to trust. Key rotations are handled by upgrading on the switch date.

*What happened.* A run exited with status `1` on a checkpoint signature failure. The tool printed the 8-hex-digit key hash of every signature on the served checkpoint, plus the hash of the trusted key whose signature was missing or invalid. The on-call engineer assumed a rotation, reinstalled, discarded the output and closed the alert.

*What went wrong.* Nobody looked the hashes up in the published fingerprints. One hash on the checkpoint was not listed there, which makes the failure a security finding.

*The test that should have been applied.*

1. Find the ECDSA key listed as signing on the date of the run. On a planned switch date, that is the old key or the new one, whichever the checkpoint names.
2. Confirm that the checkpoint has that key's hash.
3. Confirm that `axt-verify` prints a different ECDSA key as the one it trusts.

Only when steps 2 and 3 both hold is installing the release with the signing key the fix. Checkpoints signed from February 5, 2027 also bear the ML-DSA-65 key's hash, which never explains the failure unless your release has that key built in.

*Actions.* Status `1` is no longer treated as transient. The state file and output are kept, and findings go to the Anthropic account representative or Anthropic support. A separate check applies when every new event's inclusion proof fails to reproduce the signed root hash: first rule out a release that cannot rebuild the log's newest leaf version.